Thirty seconds is the default both for how long a Zoom bot's single join attempt may run (`join_timeout_ms = 30000`) and for how often the bot checks the meeting schedule when no webhook is available (`schedule_poll_interval_ms = 30000`). SDK authentication has a shorter limit of ten seconds (`auth_timeout_ms = 10000`). All three values are fields of the C++ `BotConfig` struct in the Meeting SDK Bot (Linux) guide of the Zoom plugin for Claude.